**What's the blast radius if someone removes `"global"` from our workspace's `allowed_inference_geos` while agents pinned to it are mid-task?**

Both current and future work on those agents is affected. Claude Managed Agents rechecks the `inference_geo` pin, which fixes the geography serving model requests, against the workspace allowlist on every turn. Take an agent whose `model` is:

```json
{"id": "claude-opus-5-6", "inference_geo": "global"}
```

Once the allowlist stops permitting `"global"`, a session already running with that pin refuses further turns. New sessions can't be created from the agent either. Editing the stalled session's pin isn't a way out, because the pin is fixed for a session's lifetime. Before the allowlist is narrowed, find out which agents and live sessions carry the value being removed.